Before a contact is written to Common Room, the user is meant to see the fields and values and be asked for approval, and this holds for each write, not only the first. Afterward the user should hear which data was saved, which was rejected and why. Made-up contact details are ruled out entirely. Claude receives these instructions under the "Saving" heading of the contact-research skill in the Common Room plugin, hosted in anthropics/knowledge-work-plugins.